`client.messages.stream()` is the basic way to stream a response in the Claude API Python SDK. It is used as a context manager in a `with` statement, and the stream object it provides has a `text_stream` iterator that yields the reply's text in chunks. This example prints a story from Claude Opus 5.6 as it arrives:

```python
with client.messages.stream(
    model="claude-opus-5-6",
    max_tokens=64000,
    messages=[{"role": "user", "content": "Write a story"}]
) as stream:
    for text in stream.text_stream:
        print(text, end="", flush=True)
```